**Q: With the lock-file approach for Claude Code deploy commands, I assume a second deployment just queues up and starts once the first finishes?**

No. In the Workflow Locking pattern from the advanced-workflows reference of the plugin-dev plugin's command-development skill (Anthropic's claude-plugins-official repository), the second attempt stops. The start-deployment command checks for a lock file first:

```markdown
if [ -f .claude/deployment.lock ]; then
```

When the lock exists, the command reports that a deployment is already in progress, tells the user to wait for completion or run `/deployment-abort`, and exits. When there is no lock, it creates one and proceeds with the deployment. A separate completion command does the cleanup, which lets the next deployment start:

```markdown
rm .claude/deployment.lock
```

The purpose of the pattern is to prevent concurrent workflow execution.